# Node and Python Build Pipelines for MCPB Bundles Compared

An MCPB bundle is a local MCP (Model Context Protocol) server packaged with its runtime as a single `.mcpb` zip archive, so that users can run it without Node, Python or any toolchain. The `build-mcpb` skill, one of three skills in the mcp-server-dev plugin in the anthropics/claude-plugins-official GitHub repository, gives one build pipeline for each language.

**Node**

```bash
npm install
npx esbuild src/index.ts --bundle --platform=node --outfile=server/index.js
# or: copy node_modules wholesale if native deps resist bundling
npx @anthropic-ai/mcpb pack
```

**Python**

```bash
pip install -t server/vendor -r requirements.txt
npx @anthropic-ai/mcpb pack
```

| | Node | Python |
|---|---|---|
| How dependencies enter the bundle | esbuild bundles `src/index.ts` into `server/index.js` | pip vendors them into `server/vendor` |
| Extra work in code | None is listed | The entry script prepends the vendor subdirectory to `sys.path` |
| Native dependencies | Copy `node_modules` wholesale if they resist bundling | Build them for each target platform, and avoid them if possible |
| Final step | `npx @anthropic-ai/mcpb pack` | `npx @anthropic-ai/mcpb pack` |

The two pipelines differ most in how they treat native code. A Node developer has a fallback when esbuild cannot bundle a native dependency, which is to ship the whole `node_modules` directory. A Python developer whose server relies on a native extension such as numpy has to produce a build of it for every platform the bundle targets, and for that reason the skill recommends doing without native dependencies where that is feasible.

Both pipelines end with the same command. `mcpb pack` does two jobs: it zips the directory, and it checks `manifest.json`, the file that describes the bundle's identity, entry point, config schema and compatibility, against the manifest schema.